**The `signature` covers more than messages**

A `thinking` block's `signature` extends to the top-level `system` prompt and the set of `tools`, in addition to earlier messages. For Claude API models with preserved thinking, such as Claude Fable 5.2 and Claude Haiku 5.5, this makes two changes as damaging as a message edit: re-rendering the system prompt between requests so that it differs, and letting the tool list grow when a plugin connects. Either one loses the reasoning after the edit point (`drop_block`) or fails the request (`error`).